# How to Review an MCP Server Against the mcp-builder Best Practices

These steps arrange recommendations from the mcp-builder skill's MCP server best practices reference (`anthropics/skills` repository) into a review of a server's tests, errors, network setup and documentation.

1. **Cover the five testing areas.** The reference says comprehensive testing should include all of these:
   - Functional testing verifies correct execution with valid and invalid inputs.
   - Integration testing checks interaction with external systems.
   - Security testing validates auth, input sanitization and rate limiting.
   - Performance testing checks behavior under load and timeouts.
   - Error handling tests ensure proper error reporting and cleanup.

2. **Read the error messages.** Each one should be helpful and specific and should suggest next steps, while keeping internal implementation details hidden. Confirm that resources are cleaned up properly when an error occurs.

3. **Check the network settings if the server uses streamable HTTP and runs locally.** Streamable HTTP is the MCP transport that communicates in both directions over HTTP. For a local server of that kind, confirm that the bind address is `127.0.0.1` rather than `0.0.0.0`, that the `Origin` header is validated on every incoming connection, and that DNS rebinding protection is enabled.

4. **Inspect the documentation.** It should clearly describe all tools and capabilities and include working examples, with at least 3 per major feature. It should also document security considerations, specify the required permissions and access levels, and record rate limits and performance characteristics.

Rate limits appear twice in this review, because the reference asks for rate limiting to be validated in security testing and for rate limits to be documented.